A product lead at a logistics company heard from a friend about a research interview that Claude had conducted with her. He wanted his staff to take part and went looking for it in the company's Claude for Work account, and his developer searched for a way to reach it through the Anthropic API. Neither found anything.

The tool they had in mind is Anthropic Interviewer, a research survey tool that runs on the Claude Free, Pro and Max plans. It is not currently available for Anthropic's commercial products, and Claude for Work and the Anthropic API are two examples of those products. The empty search therefore reflected the tool's availability. His friend could take part because Anthropic Interviewer runs on the Free, Pro or Max plan that she uses.